A hotel chain's developer is connecting staff sign-in to a guest-services agent on a self-hosted Claude Managed Agents server. On decoding a token, he finds no top-level `groups` claim. The group list sits inside a nested object:

```json
{"sub": "u-4821", "access": {"groups": ["front-desk"]}}
```

Two fields in the `auth.issuers` entry for an OpenID Connect issuer tell the server where to look. `groups_claim` names the claim that lists the caller's groups and defaults to `groups`. `subject_claim` names the claim that identifies the caller and defaults to `sub`. For either field, a value beginning with `/` is read as a JSON Pointer into nested claims.

```yaml
auth:
  issuers:
    - name: hotels
      issuer_url: https://login.example.com
      audiences: [guest-services]
      groups_claim: /access/groups
      roles:
        - group: front-desk
          role: user
```

His token identifies the caller in `sub`, so `subject_claim` can stay unset.